**`claude install` and the npm deprecation notice**

`claude install` is the command that Claude Code recommended to people with npm installations, starting in version 2.1.15 on January 21, 2026. That release added a deprecation notification for npm installations, which directed users to run the command or to consult the Claude Code setup instructions for more options.

```
claude install
```